**Typos in Claude Code keybindings**

*I figured Claude Code would be forgiving about small typos in the keybindings file, like `ctl+k`. What actually happens with a misspelled modifier, or a misspelled action?*

Neither binding takes effect. With a misspelled modifier such as `ctl+k`, Claude Code ignores the entire binding; the fix is to correct the spelling, here to `ctrl+k`.

An unknown action name, for instance a typo of a registered action, causes Claude Code to skip that binding. Any default binding for the key remains active, so the key keeps doing its default job instead of yours. Both mistakes in `~/.claude/keybindings.json` put a warning in the debug log, and starting Claude Code with `--debug` shows the details.